**The MCP Registry does not touch your code**

Publishing to the official MCP (Model Context Protocol) Registry, now in preview, involves no reading of or writing to the publisher's source code by the registry. A developer preparing a GitHub Personal Access Token for `mcp-publisher login github --token <YOUR_TOKEN>` can therefore leave code access out entirely. Whether the token is of the classic or the fine-grained type, it requires no repository scopes.